**List Credentials (Claude API, beta)**

List Credentials is a beta endpoint of the Claude API that returns the credentials belonging to a single vault. It uses the GET method at the path `/v1/vaults/{vault_id}/credentials`. The endpoint has one path parameter, `vault_id`, a string that identifies the vault to list credentials for. Because the vault's identifier is part of the path, each call covers one vault.

```
GET /v1/vaults/{vault_id}/credentials
```